Planning a search-and-replace across four codebases, the lead at a bike-share operator wants the exact strings. Each codebase manages Claude's uploaded instruction folders through a preview entry point that the team intends to leave behind.

The folders are Agent Skills, and the Skills API no longer needs the `skills-2025-10-02` beta header. Migrating with an SDK means calling the non-beta namespace in place of the beta one, and the spelling depends on the language:

| SDK language | Beta namespace | Non-beta namespace |
| --- | --- | --- |
| Python, TypeScript | `client.beta.skills` | `client.skills` |
| C#, Go | `client.Beta.Skills` | `client.Skills` |
| Java, Rust | `client.beta().skills()` | `client.skills()` |
| PHP | `$client->beta->skills` | `$client->skills` |

Swapping the namespace is only the first migration step. Without the header, fields are renamed, versions are identified by `skver_...` IDs, and deleting a Skill also deletes all of its versions.